To make members verify a device before they view or steer local Claude Code sessions through Remote Control, a Team or Enterprise organization needs an Owner to change one setting. The Owner opens Organization settings, goes to Capabilities, and finds the Remote sessions row. The option to switch on there, released in beta on June 25, 2026, is labeled "Require trusted devices".